CreateAgent limits in Claude Managed Agents (beta) cap the size of four fields on an agent definition:

- `tools` accepts at most 256 entries.
- `skills` accepts at most 500 entries.
- `mcp_servers` accepts at most 20 entries, and no two servers may share a name.
- `metadata` accepts at most 16 key-value pairs, with keys up to 64 characters and values up to 512 characters.